**Giving computer use specific test cases**

Computer use lets Claude control a desktop and run quality assurance (QA) for you once you supply specific test cases. Take a React component with autocomplete, where users type @ to mention files or resources. Suitable test cases are:

1. Verify that typing "Did you read @" displays autocomplete options.
2. Test that pressing Enter properly adds a mention to the text area.
3. Check that pressing backspace after adding mentions shows the autocomplete list in the correct position.

Claude works through each case systematically and documents what happens.